**What shape is the content in a session transcript?**

*Writing a parser for Compliance API transcripts and hoping one code path handles on-device and cloud sessions.*

For these elements it can, because local and remote transcripts agree. User prompts arrive as `text` blocks, and assistant responses are text output only. Tool calls and results are included with a size cap: each `tool_use` input, and each `text` entry inside a `tool_result`, is truncated to 10,000 bytes by default. You can request up to about 1 MiB each.

Don't assume a file is whole. In a local transcript, text that Claude reads from a file through tools is subject to that same truncation, so a long file can appear only in part.